# Planning memo: a question-answering assistant on self-hosted Claude Managed Agents

**Workload.** Most sessions of this assistant answer a question and end without a tool call that needs a sandbox. A few sessions run longer and are watched live by many clients through event streams. The pilot server uses `store.backend: memory`, and production will use `store.backend: postgres`.

**Sandboxes.** We propose `scheduler.sandbox_claim: tool_call` (`CMA_SCHEDULER__SANDBOX_CLAIM`). A worker can then start a session's sandbox only at the first tool call that needs it, and our short sessions use no sandbox at all. The cost is latency: the default, `immediate`, allows the sandbox to start when the session is created and gives the first tool call its shortest wait.

**Viewers.** `limits.max_streams_per_session` (`CMA_LIMITS__MAX_STREAMS_PER_SESSION`) allows 64 open event streams by default. The count is per server, and a session shares it with its threads. For example, 16 viewers who each open one stream for the session and three for its threads reach 64 on one server, and the next stream gets a `429` error. Clients must handle that response. We can raise the value, or set `0` to remove the limit.

**Concurrency by phase.** The relevant key changes with the backend.

- *Pilot (`memory` only):* `limits.max_active_sessions` caps the sessions running a turn at once. The default is `64`, and `0` means no limit.
- *Production (`postgres` only):* `scheduler.max_concurrent_turns` caps the turns per server at `128` by default. `scheduler.claim_poll_interval` controls how often a server with a free turn slot checks the database for waiting work. It starts at `1s` and can go down to `50ms`.